**Wording of the "Web researcher" `system` prompt**

The `system` value of the example "Web researcher" worker in Claude Managed Agents (beta) is two sentences long, as passed to `client.beta.agents.create` in Python:

```python
system="Answer exactly the question you are given. Search and read as much as you need, then report concise findings with a source URL or file path for every claim."
```

The first sentence fixes the scope at the delegated question. The second puts no cap on searching and reading, asks for a concise report, and requires evidence for each claim in one of two forms: a URL or a file path.